A backend team with one service in Go and another in C# needs a different package and a different client name for each when connecting to Claude Models on Google Cloud (Anthropic managed), whose SDK client is in beta. For the Go service, run `go get github.com/anthropics/anthropic-sdk-go/v2/googlecloud`, noting the `v2` in the path, and use `googlecloud.NewClient()`. For the C# service, run `dotnet add package Anthropic.GoogleCloud`; the client that this package provides is `AnthropicGoogleCloudClient`.